Noor's library-catalog server writes short book blurbs with the client's model. She would like one particular model family, any Claude model as a fallback, and fast replies. Her current code sends a second request whenever the first choice seems unavailable.

One `ModelPreferences` object in the Model Context Protocol (MCP) expresses all of this. It goes in the `modelPreferences` parameter of `sampling/createMessage`:

```json
{
  "hints": [
    {"name": "claude-3-sonnet"},
    {"name": "claude"}
  ],
  "costPriority": 0.3,
  "speedPriority": 0.8,
  "intelligencePriority": 0.5
}
```

Hints are evaluated in order, so `claude-3-sonnet` is tried first and `claude`, which should match any Claude model, comes second. On the 0-to-1 scale, speed ranks highest, then intelligence, then cost. The client MAY ignore the whole object. `ModelPreferences` is deprecated as of protocol version 2026-07-28 (SEP-2577) and remains for at least twelve months.